**One registration, many URIs**

A Model Context Protocol (MCP) server that wants to expose every file in a workspace as a readable resource does not have to register each URI separately. A single registration can cover them all by using a pattern such as `file:///{path}`, and `db://{table}` works the same way for a family of tables. Resources registered like this are called dynamic resources, and the patterns are URI templates as defined by RFC 6570. The `resources-and-prompts.md` reference in the `build-mcp-server` skill of the `mcp-server-dev` plugin describes the approach.